The Claude Tag usage page, at `claude.ai/admin-settings/usage/claude-tag`, is where an admin sets spend limits for Claude Tag, the product that runs Claude in Slack. It holds four things: the organization-wide spend limit, the default spend limit for channels, limits for individual channels, and each channel's spend measured against its limit. The page is separate from Claude Tag admin settings at `claude.ai/admin-settings/claude-tag`. Organizations that bill through a reseller don't have access to it.